**Where do I go to actually get the monthly API credits that come with my Claude plan?**

You claim them by linking a Claude Console organization, and the place to do that depends on the plan. On Max or Ultra, the link is made in Settings > Billing. On Team, it is made in Organization settings > Billing. Anthropic introduced these monthly credits for the Max, Ultra, and Team plans in a Claude changelog entry dated October 7, 2026. The credits are for the Claude Platform, where they let you run your own apps and agents without adding a payment method.